**Q: Doing header cleanup for a Claude Fable 5.2 upgrade. Is `output-128k-2025-02-19` still needed? What about the effort one?**

Remove both. The beta headers to delete depend on the model you're leaving, and older models also take the rows above theirs:

- **Claude Opus 4.7 or earlier:** any context-window beta header.
- **Claude Opus 4.5 or earlier:** `effort-2025-11-24` and `interleaved-thinking-2025-05-14`.
- **Claude Opus 4.1 or earlier:** `token-efficient-tools-2025-02-19` and `output-128k-2025-02-19`.

A Claude Opus 4.1 client therefore clears all three rows. From Claude Opus 4.5 or earlier, `fine-grained-tool-streaming-2025-05-14` also goes, but it has a replacement step: turn on fine-grained streaming for each user-defined tool that needs it.